**Pre-filling a Claude Code cloud session**

Pre-filling means adding query parameters to the claude.ai/code URL so that the form for a new Claude Code cloud session opens with values already in place. Three things can be set this way: the prompt, the repositories and the environment. A cloud session is Claude Code running on cloud infrastructure, which is Anthropic-managed by default. The feature suits integrations. One example is a button in an issue tracker that opens Claude Code with the issue's description as the prompt.